An enterprise value of $5,069M, in one illustrative DCF, is the sum of two pieces: $1,372M of present value from five years of projected free cash flow and $3,697M from the discounted terminal value. The second piece is a $6,175M terminal value divided by (1.108)^5, that is, multiplied by 0.5988, the factor also used for the fifth forecast year at a 10.8% weighted average cost of capital. The worked numbers appear in Task 3 (Valuation Analysis) of the initiating-coverage skill in Anthropic's financial-services GitHub repository, which defines enterprise value as those two present values added together.